**Q: Listing watched marks during ip-legal setup: what does it change?**

According to the `cold-start-interview` skill in Anthropic's ip-legal plugin (claude-for-legal repository), the brand protection answers feed two things: infringement triage and the portfolio renewal watcher. A watched mark is one you actively monitor for third-party use. The skill draws the line this way: "watched marks get active monitoring, unwatched marks wait for reactive review." If you answer "none — reactive only," no marks are on the watch list and they all wait for reactive review. These questions come up only for users who practice trademark, and the answers are stored in `## Brand protection` in the practice profile.